**Q: I learned the MCP Inspector from a video where you hit "Run Tool." That button isn't on my screen. Is my install broken?**

Probably not. "Run Tool" is the label in version 1 of the MCP Inspector, and version 2 calls the button "Execute Tool". The two versions of this browser-based server tester, which comes with the Python MCP SDK, look different from each other, so version 1 videos and screenshots won't line up with a version 2 screen.

In version 2, look for a switch on your server's card that connects to the server, then the Tools, Prompts, and Resources tabs that appear once connected. Select a tool, fill in its inputs, and click Execute Tool.